**Norms against broad rules in the OpenShell policy advisor guide**

The NVIDIA OpenShell policy advisor guide (v0.1.2) tells an agent drafting a policy proposal to keep it narrow. The agent should not propose wildcard hosts such as `**` or `*.com`, and should not propose `access: full` to fix a single denied REST request. Paths must not include query strings, tokens, credentials or secret values. Where the agent is unsure, it explains the uncertainty in the proposal's `intent_summary` field instead of widening the rule.